**Change request: load a backup into a second database (Kubernetes)**

**System:** self-hosted Claude Managed Agents on Kubernetes

**Prerequisites**

- Free disk space for two databases, since the current one stays until it is deleted.
- The old release's archive and settings prepared, and idle cleanup turned off.
- A database administrator login, used to create, rename, and delete databases.
- A `pg_restore` with the same major version as the database server.

**Plan**

1. Stop clients and any workers that the team started itself.
2. Read the connection string from `migrate.database.url` in the server values file, or from `database.url` if the first is unset. It names `<database>` and `<role>`.
3. As administrator, connect to the `postgres` database and run:

```sql
CREATE DATABASE <database>_restored OWNER <role>;
```

4. Right away, repeat any `CONNECT` restrictions and default privileges that the current database has.
5. Edit the connection string: change the database to `<database>_restored`, remove any password because the command prompts for it, and aim any certificate path at a copy on the machine running the load.
6. Load the backup, using the real paths of the backup and its key:

```bash
age -d -i cma-backup.agekey cma_server-<old-version>.dump.age \
  | PGSSLMODE=require pg_restore -d '<connection-string-for-restored-database>' --no-owner --exit-on-error
```

**Risks**

A failed load cannot harm the current database, because the data goes into a database of its own. A new database accepts connections from any PostgreSQL role, which could read live session text there; step 4 addresses this.

**If the load fails**

Fix the cause, run `DROP DATABASE <database>_restored;`, and redo the steps that create the database and load it.